Debt in a Leveraged Buyout (LBO) model can only be paid down with cash that is available and in priority order, and no ending balance may go negative. Interest should run on the appropriate balance, which is typically the one at the beginning of the period, while that opening figure must tie back to sources or the previous period. Totals across tranches must also add up. These conditions apply when a model has debt/financing schedules, and they appear in the verification checklist of the lbo-model skill in the model-builder plugin of anthropics/financial-services.